The Environment, Memory, and Usage sections of a Claude project's **Project settings** each cover a different area. Environment has **Repositories in every thread**, the repositories new cloud threads clone, and **Cloud environment**, the environment those threads run in. Memory has **Initial goal**, the project's one-line goal, along with the project's memory files. Usage reports token use by thread. A cloud thread is a task Claude runs as a cloud session. Projects are in public beta on Pro, Max, Ultra, Team, and Enterprise.